A psychiatrist's draft protocol says the trial will measure "improvement in mood." Her site staff ask which assessment to use, at which visit, and who decides unclear cases.

The clinical-trial-protocol skill's FDA clinical protocol template, in anthropics/healthcare, anticipates these questions in Section 3 Objectives and Endpoints. An endpoint is a specific measurement or observation of the intervention's effect, and the template asks for succinct but precise definitions of those addressing the primary and secondary objectives. Its examples include specific laboratory tests that define safety or efficacy, clinical assessments of disease status, assessments of psychological characteristics, patient reported outcomes, behaviors and health outcomes.

Each definition should include the study visits or time points at which data will be recorded or samples obtained, and describe how the endpoint will be adjudicated, if applicable. She names the assessment, lists its visits and adds any adjudication process.